Is switching worth the risk? A developer maintaining a grant-research assistant wonders this after noticing that the Claude model it calls has a newer version. On Claude Platform, upgrading the model is often a saving. Across Anthropic's tested upgrades, the newer model cost up to 40% less on typical workloads and up to 87% less per solved task on a coding benchmark, with neutral latency. There was no quality loss on SWE-bench Pro or Terminal-Bench 3, and most upgrades gained.

The exceptions matter for this product. Two upgrades cost more in some tests, and Claude Fable 5.2 scored lower on one research benchmark. The developer should therefore run both versions on the assistant's own tasks, compare cost per completed task rather than per token, and run the winner in shadow on a slice of traffic before cutover.